Priya builds the backend for a small travel booking site that already runs on AWS. Her manager wants Claude in the product next quarter, and so far she has pieced together blog posts that each cover one small step. She wants a single structured path with a known time commitment that she can put on her calendar.

The Claude Academy course "Claude with Amazon Bedrock" fits her need. It takes 8 hours and is about integrating and deploying Claude through Amazon Bedrock. Its scope covers API implementation, tool use, RAG pipelines (RAG stands for Retrieval Augmented Generation), agents, and production-ready applications on AWS. Priya can block out those 8 hours knowing that the material reaches production applications on the cloud her team already uses.